Looking to the API for a span about a bash command that ran in your own Claude Managed Agents sandbox turns up nothing, because the API emits no tool spans for tools executed in a self-hosted sandbox. That tracing happens in the process of the SDK environment worker (Python, TypeScript or Go), once it has a tracer provider and the sandbox can reach the backend. In the resulting OpenTelemetry trace, the tool spans for one work item sit beneath a single span named `anthropic.environment.work`.